**Support thread: "The Friday report never came back after we fixed the vault"**

*Product: Claude Managed Agents scheduled deployments (beta, `managed-agents-2026-04-01`), Python SDK. A scheduled deployment creates an agent session at each cron occurrence.*

**Customer:** Our Friday report deployment failed because it referenced a vault that a colleague had archived. We updated the deployment to point at a different vault. Another Friday has passed and no session was created.

**Support:** Check `paused_reason` on the deployment. If `paused_reason.error.type` is `vault_archived_error`, the failed trigger paused it, since that field copies the failed run's `error.type`. Had a teammate called `pause`, you would see `{"type": "manual"}` instead.

**Customer:** It shows `vault_archived_error`. But the cause is gone.

**Support:** Removing the cause is half of the recovery. For an archived environment, an archived vault or a vault that can't be found, you either repair that resource or update the deployment to reference another, and then you unpause. Try it by hand first, because manual runs work on a paused deployment:

```python
client.beta.deployments.run(deployment_id)

for run in client.beta.deployment_runs.list(deployment_id=deployment_id):
    print(run.created_at, run.session_id or run.error.type)

# once the manual run shows a session ID:
client.beta.deployments.unpause(deployment_id)
```

`run` creates a session immediately, and its record has `trigger_context.type: "manual"`.

**Customer:** Will unpausing produce the report we missed?

**Support:** No. Unpausing clears `paused_reason` and picks up at the next scheduled occurrence. Occurrences that fell inside the pause are never backfilled, so the next scheduled session is the coming Friday's.